A radio-ad scriptwriting service has learned which station groups qualify for zero data retention (ZDR) and which don't, yet all requests still travel one path. The developer wants to know what order the work goes in.

On the Claude API, Claude Platform on AWS, and Claude Models on Google Cloud (Anthropic managed), the two groups of end customers are separated by workspace, in four steps:

1. An organization admin creates a workspace for each group of traffic.
2. An organization admin turns on 30-day retention for the workspace that serves ineligible end customers.
3. The developer sets up workloads so that each request goes through the right workspace.
4. On the Claude API, the developer sends one test request through each workspace.

Since the first two steps need an organization admin, the developer lines one up before changing any code.